# Pilot checklist: one device before a Claude Desktop 19.28495.1 rollout

Use this checklist for Claude Desktop on 3P (third-party inference) on a network with a TLS-intercepting proxy and a PAC (proxy auto-configuration) script.

**Before any update**

- [ ] Each private root and intermediate certificate in the chain has been saved by itself as PEM in `corp-ca.pem` and inspected:

  ```bash
  openssl x509 -in corp-ca.pem -noout -text
  ```

- [ ] Certificates that show `CA:TRUE`, and whose extended key usage (if any) includes `TLS Web Server Authentication`, are marked as continuing to work.
- [ ] Any certificate with different output means one pilot device updates first.

**Certificates on the pilot device**

- [ ] Sessions start without `INVALID_PURPOSE`. If the error appears, a reissued certificate goes wherever the old one is, on devices and on the proxy or gateway, and the old copies are then removed.

**Session routing, in `main.log` in the app's logs directory**

- [ ] Any `Keeping system proxy` line is accounted for. It means the app reused the last proxy after a direct, SOCKS, or missing answer from the OS.
- [ ] Any line containing `handing out no proxy` is expected. It marks a local Code session that received no proxy.
- [ ] `Skipping SOCKS proxy entry` lines are noted, since they show that the OS answered with a SOCKS proxy.

**The sandboxed shell (where task commands run), in `cowork_vm_node.log` in the same directory**

- [ ] If a proxy key is pinned from managed configuration, `[VM:start] guest egress pinned to fixed proxy at …` or its `PAC script at …` form is present.
- [ ] `[VM:start] PAC fetch from … failed (…); guest connects directly` is absent. That line means the sandbox did not download its copy of the PAC script and connects directly.